**Why adding up your own content gives too small a number**

A tally of only the text that an application wrote misses part of an async tools prompt in the Claude Messages API. The API adds text to results. The wait tool takes up tokens too, and so does each call that still reaches Claude after a compaction summary. To get a figure that includes all three, use token counting, which handles async tools by the rules that govern a Messages request.